**Where `!fork` can be run**

`!fork`, the Claude Tag (Claude in Slack) command that continues a conversation in a new thread, works from threads in public channels only. Threads in private channels, direct messages (DMs), and group DMs can't be forked. The reason is that forking would carry the conversation to a different audience. Within a public channel, the thread must also be one that Claude is already part of.